# Code review: `cma-values.yaml` for a self-hosted Claude Managed Agents cluster

This pull request adds the values file for `cma-sandboxes`, the Helm chart that runs the dispatcher and sandbox pods of self-hosted Claude Managed Agents on Google Kubernetes Engine (GKE). The agents summarize documents that outside users submit, using only tools already in the sandbox.

```yaml
platform: gke
image:
  registry: us-docker.pkg.dev/my-project/cma
  pullPolicy: IfNotPresent
egress:
  mode: publicInternet
  cmaServer:
    pods:
      namespace: cma-server
      matchLabels:
        anthropic.com/role: server
    port: 8400
```

**`release` is missing.** Copy that line, such as `release: 1.2.3`, from `cma-server-values.yaml` to the top level here. The sandboxes chart rejects `helm upgrade` without it, as the server chart does. Add it before you run:

```bash
helm install cma kubernetes/chart --namespace cma -f cma-values.yaml --wait
```

**`publicInternet` is too wide.** Submitted documents are untrusted content, and a prompt injection can make the agent send data to any address that the sandbox reaches. This mode is only for agents that need the whole internet and handle neither sensitive data nor untrusted content. These commands need no network, so `closed` fits, though `pip install` and `curl` to a website fail there. If certain hosts become necessary, use `gateway`.

**`clusterCIDRs` is absent.** Any file that does use `publicInternet` should list the cluster's public API endpoint, for example `203.0.113.10/32`, under `egress.clusterCIDRs`. The built-in blocks cover `10.0.0.0/8`, `172.16.0.0/12`, `192.168.0.0/16`, and `100.64.0.0/10`. Pod, service, or node ranges beyond those must be listed too.

**`IfNotPresent` comes with a rule.** It uses images already on the nodes, whereas the default keeps sandboxes from starting during a registry outage. Never push a new image under an existing tag with this policy, or nodes go on running the old one.